**New to this. What order do I do things in to add an agent to a Claude Code plugin?**

The agent-development skill in the plugin-dev toolkit (anthropics/claude-plugins-official) lays out nine steps for creating an agent, an autonomous subprocess that handles multi-step tasks:

1. Define the agent's purpose and triggering conditions.
2. Choose a creation method, AI-assisted or manual.
3. Create the `agents/agent-name.md` file.
4. Write frontmatter, the YAML block at the top, with all required fields (`name`, `description`, `model`, `color`).
5. Write the system prompt following best practices.
6. Name 2-4 trigger scenarios in the description as prose, and detail them in a "When to invoke" body section.
7. Validate with `scripts/validate-agent.sh`.
8. Test triggering with real scenarios.
9. Document the agent in the plugin README.